**commerce-agents `merchant-mcp-server`: where does it get its tool descriptions?**

From the registry, `merchant_agent.tools.registry`. The reference merchant MCP server in anthropics/commerce-agents reads its tool descriptions from there at startup. This server is the piece you host yourself: it sits over a `MerchantBackend`, in front of your back-office systems, and provides the hosted merchant agent on Managed Agents with merchant tools such as `search_listings` and `apply_change`. The read happens when you launch it:

```bash
python merchant-agent/managed-agents/merchant-mcp-server/merchant_mcp_server.py
```

The custom tools in the agent's `agent.yaml` manifest are derived from that same registry, so the server's descriptions and the manifest's presentation tools share one origin.